**What to write when allowing a custom tool**

Listing a custom tool in `allowed_tools`, or in the `tools` allowlist of a sub-agent, calls for its full name. To build it in the Claude Agent SDK for Python, look at the key under which the server from `create_sdk_mcp_server` was placed in `mcp_servers`. Join the prefix `mcp`, that key and the tool's name with double underscores. With `mcp_servers={"myserver": my_server}` the result is `mcp__myserver__tool_name`, following the pattern `mcp__<server_key>__<tool_name>`.

```python
researcher = AgentDefinition(
    description="When the orchestrator should delegate to me",
    prompt="You are a research analyst. Given a question, ...",
    tools=["mcp__myserver__tool_name"],
)
```